**Which `temperature` and `top_p` values are rejected on Claude 4.7 and later**

`temperature` and `top_p` are restricted in the Claude API's OpenAI SDK compatibility layer for Claude 4.7 and later models and for Claude Mythos Preview. On those models, a request returns a 400 error if `temperature` is below 1, and likewise if `top_p` is anything other than `0.99`. The recommended handling is to omit both fields from the request.